**`ZoomMtg.join` error handling in Client View**

`ZoomMtg.join` is the join call in the Client View of the Zoom Meeting SDK for Web, and it accepts `success` and `error` callbacks. The Zoom plugin in Anthropic's knowledge-work-plugins repository handles failures by switching on the numeric `err.errorCode` and falling back to `err.errorMessage`. Here 3004 is a wrong password, 3712 an invalid signature, and 4012 a missing OBF token (App Privilege Token).

```javascript
ZoomMtg.join({
  // ... options
  success: (res) => {
    console.log('Joined successfully');
  },
  error: (err) => {
    console.error('Join failed:', err);
    
    switch (err.errorCode) {
      case 3004:
        alert('Incorrect meeting password');
        break;
      case 3712:
        console.error('Signature invalid - check SDK secret');
        break;
      case 4012:
        console.error('OBF token required for external meetings');
        break;
      default:
        console.error(`Error ${err.errorCode}: ${err.errorMessage}`);
    }
  }
});
```